**Two things I'd like an agent to check with `edgartools`: how a company's stated risks changed since last year, and what insiders have been trading. Any shortcuts?**

The `edgartools-sec-data` skill in Anthropic's Research Desk workshop has a pattern for each. For the year-over-year risk-factor diff, list the company's 10-K filings. That list is sorted, so take the first two, which are this year's and last year's, pull Item 1A (Risk Factors) from each, and compare them. For insider activity, ask for Form 4, which lists insider transaction filings.

```python
from edgar import Company

company = Company("NVDA")
company.get_filings(form="10-K")   # sorted; take the first two
company.get_filings(form="4")      # Form 4 insider transaction filings
```